**Guide: Matching a Research Task to a Quillit Feature**

Quillit is Civicom's Claude-based product for qualitative market researchers. Anthropic's case study on Quillit lists five functions that Claude powers, and each one answers a different need.

**To get the key points of a long conversation,** use transcript summarization. Quillit has Claude summarize interview transcripts.

**To ask something specific of the data,** query it. Researchers can put specific questions to their qualitative data.

**To trace a finding back to its origin,** rely on contextual citations. These are precise references to transcripts and video recordings.

**To explore one insight further,** use conversation threading, which allows researchers to explore specific insights.

**To see the whole study at once,** turn to the research overview. It gives a bird's-eye view of all research questions and responses across all interviews.

**What data can go in.** According to the case study, Quillit can accommodate the combination of all types of research data, whichever platform was used to capture it. One client said: "Once oriented, Quillit is very easy to use. I like the ability to segment responses in an easy way and with a single file. I like that it will accommodate multiple file types."

**How much data at a time.** Anthropic's case study says Quillit processes more interview data simultaneously thanks to Claude's expanded context window, the amount of material a model can take in at once. It names no model version for this point.